A no-code form builder lets customers attach a Claude step to a form, with an "instant answer" toggle that skips reasoning. The toggle should be greyed out for models that can't do it, and the developer needs the allowlist.

On the Claude Messages API, thinking can be turned off on these model IDs:

- Opus: `claude-opus-5`, `claude-opus-4-8`, `claude-opus-4-7`, `claude-opus-4-6`, `claude-opus-4-5-20251101`
- Sonnet: `claude-sonnet-5-5`, `claude-sonnet-5`, `claude-sonnet-4-6`
- Haiku: `claude-haiku-5-5`, `claude-haiku-4-5-20251001`

Claude Sonnet 5.6 always thinks and is not on the list. The toggle sets `thinking.type`, and the value depends on the model. Claude Sonnet 5.5 takes `between_tools`, while Claude Haiku 5.5 and Claude Opus 5 take `disabled`, each at `high` effort or lower. Reading `capabilities.thinking.types` from the Models API before a request shows which value a model accepts; an unsupported one returns a 400 error.